An analyst named Gareth is building a dashboard of who signed in to the company's Claude apps gateway and from which address. He has been guessing at event names from sample log lines.

The gateway's audit events, single-line JSON records written to stderr, have fixed names. They include `config.load`, `session.mint`, `session.refresh`, `device.authorize`, `device.verify`, `device.callback`, `device.token`, `auth.denied`, `access.denied`, `access.public_client`, `inference`, `managed.serve`, `desktop_bootstrap.serve`, `desktop_bootstrap.denied`, `spend.blocked`, `admin.denied`, `admin.limit.upsert`, and `admin.limit.delete`.

Fields vary by event, so the dashboard can't assume one shape for all of them. For Gareth's question, the useful records are the successful mint and refresh events, `session.mint` and `session.refresh`. These carry `sub`, `email`, `client_ip`, and the result.